**Exercises with answers: metrics in the hillclimb/v2 schema**

Hillclimb evals hand results from an adapter to a report renderer through `state.json`. Try each question before reading its answer.

**1.** What is missing here?

```json
{ "label": "Tone", "kind": "judge" }
```

*Answer.* The `id`. A `Metric` consists of `id`, `kind` and the optional `label`, `scale` and `better`. The `id` is required, and `scores{}` is keyed by it.

**2.** Match each output to a `kind`: (a) a mean with its standard deviation, (b) a percentage with a count such as 18/24, (c) a float score with an `explanation` for every rep.

*Answer.* (a) is `"float"`, rendered as mean±sd. (b) is `"binary"`, rendered as % (n/N). (c) is `"judge"`. These are the only three kinds.

**3.** The metric `tone` is graded on every row in `examples[].results`. An adapter also emits the variant below. Does the report display 9.1?

```json
{ "id": "v2", "metrics": { "tone": 9.1 } }
```

*Answer.* That value is ignored. The `metrics` map on a variant is reserved for metrics that exist only at summary level. For anything present in the rows, the UI derives the figure from the rows.

**4.** A colleague wants different metric and runtime columns for the flow `triage` and starts writing a new adapter. What is the shorter route?

*Answer.* Write `.claude/hillclimb/triage/_state.json`. The built-in adapter forwards `metrics` and `perf_fields` from `.claude/hillclimb/<flow>/_state.json` whenever they are present, so no custom adapter is needed.